**Six tools for crypto options data in Claude**

Options data on digital assets is reachable from Claude through a group of six tools. Four are named `fetch_options_instruments`, `fetch_options_tick`, `fetch_options_ohlcv` and `fetch_options_orderbook`, and the remaining two, `fetch_options_oi_tick` and `fetch_options_oi_ohlcv`, carry `oi` in their names. The Claude marketplace lists this group under "CoinDesk", the entry for the CoinDesk Data & Indices Connector, which is built for traders, analysts and researchers.